**Pointing at a pixel position in the browser viewport**

When a browser action in the Claude platform's beta Messages API targets a position, it gives two numbers, neither below 0. The distance in pixels from the viewport's left edge goes in `x`, and the distance from its top edge goes in `y`. Both are viewport pixels, which share their frame with a full-viewport screenshot.

```json
{"type": "coordinate", "x": 120, "y": 340}
```

This object is named `BetaBrowserCoordinateTarget`.